**Q: Isn't plain string matching too crude for evaluating Claude's output? I figured any serious eval needs a model doing the grading.**

Where code can check an answer, it is the method to prefer. Claude Academy's Introduction to Evals course describes code-based grading as the quickest and most reliable way to grade, and it scales to any number of cases. Your code checks either that an answer matches its expected answer exactly or that it contains a key phrase. In Python, the two checks look like this:

```python
exact_match = answer == expected
has_phrase = key_phrase in answer
```

A project ID such as `MER-2524` is either right or wrong, so exact match handles it. Save model-based grading, called an LLM judge, for answers where two different sentences can both be right.